**Can I install it the normal way, without a special link?**

*Sorry if this is basic. I always add extensions from inside my editor and I'd like to do the same for Claude. What do I type?*

Open your editor's Extensions view and search for "Claude Code". That's a supported way to install the Claude Code extension, and it's an alternative to the direct links, `vscode:extension/anthropic.claude-code` for VS Code and `cursor:extension/anthropic.claude-code` for Cursor.

Anthropic submits extensions for publication to the Visual Studio Marketplace and the Open VSX Registry, but extension marketplaces are third-party software that Anthropic doesn't endorse, maintain, or audit. After the install, open Claude Code and sign in.